**Deleting a Plugin without a beta header**

A Claude Enterprise organization can send a Plugin deletion request to the Claude API with no beta header at all, provided the request includes `anthropic-version`, for example `anthropic-version: 2026-10-21`. That version header is mandatory whenever the beta one is absent from a call to the Plugins API's Delete Plugin endpoint, `DELETE /v1/organizations/plugins/{plugin_id}`. The optional header, still accepted if sent, is `anthropic-beta: ce-plugins-2026-09-01`.